One machine's uptime figure came out at 118%, and the analyst who builds the operations dashboard is tempted to cap it at 100 so that the chart looks sensible. The `daily-production-report` skill in the Claude for Manufacturing plugin takes the opposite position.

OEE is the product of three components: availability, performance and quality. When any of them falls outside 0–100%, the skill's OEE reference tells Claude to report the value along with the likely denominator cause, and adds: "Never clamp".

The analyst's figure is availability:

```
Availability = run time / planned production time
```

A result of 118% is a finding about the schedule definition. A machine that ran hours it was never scheduled for can push run time past planned production time, and silently capping the value would hide both the overtime and the definitional problem.